**Q: Two of our engineers are arguing. One wants to begin small and scale up, the other wants to begin big and trim down. Who's right about Claude models?**

Both positions match a recognized approach, since Claude Platform has two general ways to choose the first model you test.

The first engineer is describing efficiency-first. You begin on a faster, more cost-effective model such as Claude Haiku 5.5, and you upgrade only if a specific capability gap makes that necessary.

The second is describing capability-first. You begin on a highly capable model, Claude Opus 5.6, and optimize for efficiency afterward, for example with a lower effort level (the parameter that trades intelligence for speed and cost) or a more efficient model.

Let the task settle the argument. Tight latency, cost sensitivity, prototyping, or high-volume straightforward work favors efficiency-first. Complex tasks where intelligence matters most favor capability-first.